**`ClaudeAgentOptions.env` and `options.env`**

`ClaudeAgentOptions.env` in Python and `options.env` in TypeScript set environment variables for an individual Claude Agent SDK call, including telemetry variables. Use them when agents sharing one process need different telemetry settings. The two languages differ. Python merges `env` on top of the inherited environment. TypeScript replaces the inherited environment completely, so include `...process.env` to keep `PATH`, `ANTHROPIC_API_KEY`, and other variables. Below, `OTEL_ENV` and `otelEnv` hold your telemetry variables.

```python
options = ClaudeAgentOptions(env=OTEL_ENV)
```

```typescript
options: { env: { ...process.env, ...otelEnv } }
```